**Finding out whether a no-output decline is billable**

A model on the Claude API declines without writing anything, a second model answers, and the developer wonders whether the first attempt will be charged. The answer turns on the category of the decline, since attempts that stop before any output are billed only in the billed categories. In server-side fallback (beta), that category is not part of the token counts. It appears on the `fallback` block that follows the declined attempt, in the field `trigger.category`.